**Handling `pause_turn` in an async tools loop**

`pause_turn`, on a Claude Messages API response that holds an unfinished server tool or MCP connector call, tells the application to return that response with no `user` message following it. A late result, the second `tool_result` that carries an async call's outcome, goes out after the next response that isn't paused. Sending it with the paused response isn't rejected by the API. The risk is that a model that supports async tools, such as `claude-opus-5-6`, might read it as text inside the other tool's output, tell the user, and wait.